# Decision guide: quick or full setup in privacy-legal

The cold-start-interview skill of the privacy-legal plugin (GitHub repository anthropics/claude-for-legal) asks each user to choose between two setup paths. DPA below means data processing agreement, PIA means privacy impact assessment, and DSAR means data subject access request.

**Choose quick if two minutes is what you have.** This path captures your role, the side of a DPA you sit on (processor, controller or both) and your primary jurisdictions. The skill tells Claude to ask only Part 0 of the interview, which covers role, practice setting and integrations, plus the regulatory footprint. Everything else is written to the configuration with `[DEFAULT]` markers, including DPA positions, DSAR timing and PIA thresholds. The closing message tells the user that output which feels off is usually a default that should be tuned.

**Choose full if you can spend 15 minutes.** It adds your DPA playbook positions on both the processor and controller sides, a PIA template structure taken from a reference PIA, your full regulatory footprint and your processing-activity seeds.

**Weigh the cost of defaults.** The skill's explanation is that every command in the plugin reads the configuration this interview writes. A generic configuration produces a default DPA position, a default PIA format and a default DSAR workflow, along with a review that handles a B2B processor agreement the same way as a consumer-controller one.

**The choice can be revisited.** After a quick setup, the first command below runs the whole interview at any time, and the second redoes a single part:

```
/privacy-legal:cold-start-interview --full
```

```
/privacy-legal:cold-start-interview --redo <section>
```

The opening preamble gives the upgrade command in its shorter form, `/cold-start-interview --full`.